Chat and Cowork unified is the setting that turns on unified Claude, and it comes first among new cloud features after a Claude Enterprise organization applies the unified HIPAA configuration. Wait one hour after applying. Then go to Organization settings > Capabilities, make sure chat and code execution are on, and turn on Chat and Cowork unified. Next, in Organization settings > Claude Code, turn on cloud sessions before Remote Control. If the organization uses custom roles, check that each role includes the feature.